**What does `org_compliance_api_settings_updated` mean? It appears twice in our Activity Feed, a few days apart.**

That activity is logged whenever the Compliance API is turned off, or back on, in Claude Console. A pair of them a few days apart fits someone disabling it and then re-enabling it. The entries form an audit trail, showing who changed the setting and when.

The disable gets recorded even though other activity isn't captured while the Compliance API is off (Access Transparency events are the other exception). If your two entries do bracket an off period, the feed will be mostly empty between them, and the activity missed in that window can't be recovered later.